**Our contract analysis backlog keeps growing, and adding human reviewers is slow and pricey. Is volume something Claude helps with?**

Yes, volume is one of the main reasons to use it. Reviewing documents by hand at large scale can take a lot of time and money. Claude can process and summarize vast amounts of legal documents rapidly, which significantly reduces both the time and the cost of review.

Contract analysis is one of three tasks where this is particularly valuable. The other two are due diligence and litigation discovery, and efficiency is crucial in all three. Before you run the backlog through Claude, decide which details each summary should contain and how you will judge the quality of the results.